**Breaking a document into manageable pieces before retrieval**

Before any embedding or searching happens, a retrieval-augmented generation (RAG) flow divides its input document into manageable pieces so that each can be handled on its own. Claude Academy's course "Claude with Google Cloud's Vertex AI" opens its five-step flow this way, cutting the example file report.md along its logical sections. Each resulting piece is a chunk, and the course's own Python helper that produces them is `chunk_by_section`:

```python
chunks = chunk_by_section(text)
```